**Q: I've got a folder of runbooks and really don't want to write a block per file. How do I publish the whole directory as a Claude skill in Terraform?**

Use a `dynamic "file"` block, as the documentation for the Anthropic Terraform provider's `anthropic_skill` resource does:

```terraform
resource "anthropic_skill" "from_directory" {
  dynamic "file" {
    for_each = fileset(path.module, "runbooks/**")
    content {
      path   = file.value
      source = "${path.module}/${file.value}"
    }
  }
}
```

This example publishes every file under `runbooks/`. The `for_each` iterates over the matching files. For each one, `path` is its path in the skill and `source` is its location on disk. One condition applies: the directory's name must match the `name` in that directory's `SKILL.md`, here `runbooks/SKILL.md`.